# Decision guide: dynamic workflows on or off for a Managed Agents agent

Dynamic workflows in Claude Managed Agents (beta) let an agent write a program that runs many agents in phases, which the server executes in the background as a workflow run. Four questions settle whether to enable them.

**Does the agent run on Amazon Bedrock?** Then the choice is already made. Bedrock's `multiagent` field takes only `{"type": "coordinator", "agents": [...]}`, a type that cannot start runs, and it offers no advisor models. On other platforms use `multiagent_20261001`, which depends on the `managed-agents-2026-04-01` beta header.

**Does the agent use other agents, or face a job with many pieces?** Enable workflows. Checking many sources against each other, reviewing hundreds of documents and applying one step to many items all qualify. The gain is clearest when the pieces outnumber what a roster (the coordinator's list of delegate agents) can run simultaneously, since a run completes them with no batches.

**Has someone asked to keep cost down, or ruled workflows out?** Leave them off, and do it in writing, because `multiagent_20261001` enables workflows unless told otherwise:

```json
{"type": "multiagent_20261001", "workflows": {"type": "disabled"}}
```

A job description that simply never mentions workflows is not a request to disable them.

**Are you migrating a `coordinator` agent whose single entry was an advisor?** Such an agent works alone, so set `subagents` as well as `workflows` to `{"type": "disabled"}`.

Whenever the answer is "on", give the session a budget. All the agents in a run spend tokens, and the budget is the limit on that spending.